**Timeline: a corporate-legal practice profile from first question to first month**

The corporate-legal plugin in Anthropic's claude-for-legal repository keeps a lawyer's house approach in a config file called the practice profile. Its cold-start-interview skill describes how the profile is built and how it develops.

**Opening the interview.** Claude is told to ask which modules (practice areas) are live before interviewing, and not to assume that all are. A deal-only attorney skips public company governance setup.

**Collecting seed documents.** The diligence request list and issues memo, which serve as samples of house practice, are requested only when the M&A module is active. A board-only attorney does not need to provide them.

**Before finishing.** The skill has Claude re-read the profile. It asks again wherever a skipped or vague answer left a placeholder. It notes each active module that lacks a seed document and asks for one when available. It also updates the `*Active modules:*` line at the top of the plugin config so the line lists exactly the modules that are on.

**After the profile is written.** Claude closes with a note saying that the profile learns, and that ten minutes of setup gives a working profile.

**During use.** The note explains that output which feels off usually means a position to tune, and that the output will identify it. The user can say "update my playbook to prefer X" or "change my escalation threshold to Y" for the relevant skill to write the change, edit the config file directly, or re-interview one part:

```
/corporate-legal:cold-start-interview --redo <section>
```

**After a month.** The note says that the profile then "reads like you wrote it yourself."